"Before you discard an ephemeral artifact, save the prompt or layout" is advice from the Claude Code team in Kevin Martin's December 16, 2026 article. An ephemeral artifact is something Claude makes for a short-lived purpose, like a meeting brief or a mockup. Several of the team's own examples had a limited shelf life, yet the team kept parts of them to reuse in the future.